**Something changed outside the repository, and the apply stopped**

An environment deleted in the Claude Console, an agent edited there, or a deployment that paused itself after a failed run all have the same effect on `ant apply` (`ant` CLI 1.30.0 or later). So does a manual pause or unpause. The plan closes with `This plan cannot be applied:` plus a reason, and the command exits with `refusing to apply`. Read the reason and confirm that no other changes were made to your Claude API resources, since the override replaces those too and won't unpause anything. To overwrite the edit or create a replacement resource, rerun with `--force`.